Before an Eksplane Terraform plan is applied, three questions can be put to it: which things it will destroy or replace, for what reason, and with what effect on workloads and data. Answering them, for instance after someone has shared a terraform plan, is the role of `review-plan`, a skill in the Eksplane plugin from the Claude marketplace.